A graduate student building a data-collection app for her lab had a design sketched out and a half-finished codebase. She wanted a second opinion on the structure and on the code itself, and wondered what exactly she would get by installing Codetenet, the Kasadara Technology Solutions plugin in the Claude marketplace. The plugin includes a single item: a skill named `software-engineering`. Its description states its job as to "Review or improve software engineering decisions and code quality using established principles and laws." The description also says when the skill applies: it is for use when the user requests things such as architecture evaluation, implementation planning, code review or debugging. Her two needs, evaluating the design and reviewing the code, both appear among those named request types.